**Q: We run a broker that mints GCP access tokens. Can `AnthropicGoogleCloud` use it and stay away from `google.auth`? What about expiry?**

Pass `token_provider`, a callable returning a GCP access token. This argument of the Anthropic Python SDK's `AnthropicGoogleCloud` client suits setups with an existing token-minting layer (a sidecar, proxy or broker) where the SDK shouldn't talk to `google.auth` at all:

```python
from anthropic import AnthropicGoogleCloud

client = AnthropicGoogleCloud(
    project="your-gcp-project",
    location="us-central1",
    workspace_id="wrkspc_...",
    token_provider=lambda: my_token_broker.fetch(),
)
```

Here `my_token_broker` is your own object. The provider is invoked on every request, so it can refresh tokens internally. On `AsyncAnthropicGoogleCloud` it may be async or return an awaitable, and sync providers are run off the event loop. Supply `project`, since none can be resolved from an explicit provider.